During intake for a new engagement, Renée, a senior associate, chose the clean-team confidentiality level and now wonders where to explain that choice. The regulatory-legal plugin in Anthropic's claude-for-legal repository gives each engagement, or matter, a `matter.md` file through its matter-workspace skill, and the template for that file ends with this section:

```markdown
## Notes on confidentiality

[If heightened or clean-team, describe why. Who may see matter files. Whether cross-matter context is permissible even if globally on.]
```

When a matter is heightened or clean-team rather than standard, Renée records three things there: the reason for the level, the people who may see the matter's files, and whether cross-matter context is permissible for this matter. The third point refers to the `Cross-matter context:` flag in the practice-level CLAUDE.md, and the note addresses it even when that flag is on for the whole practice.